**Q: What order does the sample P&L write-up in the Small Business plugin's month-end-prep skill go in?**

The sample profit-and-loss (P&L) narrative in that skill of Anthropic's Small Business plugin has five parts. First is a bold headline giving net income and its month-over-month change: "March came in at USD 4,150 net — your best month yet, up 34% from February." Revenue follows, with its driver, the Spring Collection launch on March 8. Gross margin is third, along with why it slipped from 62% to 60%. A short paragraph on other expenses comes next, noting they were flat apart from Shopify fees. The narrative ends with a numbered watch list for the next month, April, containing three items.